A customer support supervisor works from a team inbox that several agents share, and she sometimes hands saved documents straight to Claude. Her company blocks certain labeled Microsoft 365 content from Claude, and she asks whether her routine falls under that rule.

Neither part of it does. Sensitivity label blocking, announced on November 18, 2026 as a best-effort public beta for Claude Enterprise plans, keeps Claude from reading content that carries chosen Microsoft Purview sensitivity labels, but only where labels are checked. Claude for Outlook can't check labels on messages in shared and delegated mailboxes, which includes her team inbox. Files uploaded to Claude aren't checked for labels, and neither are files read locally in Claude Cowork. A document carrying a blocked label isn't screened when she uploads it herself. Anthropic says the feature doesn't replace an organization's own data protection controls.